# Troubleshooting: unexpected results in the `mcp-proxy` log

This entry applies to an MCP tunnel in Claude Enterprise deployed with Docker Compose. The tunnel's proxy, `mcp-proxy`, logs `request completed` lines, which you read after an organization member makes a test tool call through a connector in claude.ai. In such a line, `request_host` carries the connector's hostname and so tells you which connector the line belongs to, while `status` carries the MCP server's response.

**Symptom: the line shows `401`.**
Check when it was logged. A `401` from before the member signed in to the connector is normal and calls for no repair. If the `401` is the status for the tool call itself, made after sign-in, it counts as an unexpected status, covered next.

**Symptom: the tool call has a status other than `200` or `202`.**
The tunnel isn't verified. Find where the request failed before treating the install as working.

**Symptom: no line appears for the call.**
First rule out timing. The check is meant to run within 2 minutes of the call, because the command reads only the last 2 minutes of the log:

```bash
docker compose logs --since 2m mcp-proxy | grep "request completed"
```

If more time has passed, have the member repeat the call and rerun the command promptly. When the tunnel runs on several clusters or hosts, read the log on each of them, and keep repeating the call until every one shows a new line. The exception is a procedure that names the install to test. If a timely check still turns up no line for the call, the next job is to find where the request failed.